Setup of the Microsoft 365 connector for Claude Desktop in Claude for Government happens in two stages. First, someone with administrator access in Microsoft Entra ID registers an application in the agency's Microsoft tenant. Next, an organization owner or tenant administrator expands the **Microsoft 365** card on the Config page and enters the application's details: the **Application (client) ID** and **Directory (tenant) ID**, both copied from the application's **Overview** page, along with the Microsoft cloud the tenant belongs to.